One engineer says that a useful Claude.ai conversation has vanished from a team project. Another says that she tried to remove an old one and it is still there. Their administrator wants to check both stories with one query.

The Compliance API keeps the two outcomes apart. `claude_chat_deleted` (`ClaudeChatDeleted`) records that a Claude.ai chat conversation was deleted, with `claude_chat_id` (for example "claude_chat_01HX...") and an optional `claude_project_id` for the project it belonged to, if any. `claude_chat_deletion_failed` (`ClaudeChatDeletionFailed`) records that a request to delete a conversation failed.

```http
GET /v1/compliance/activities?activity_types[]=claude_chat_deleted&activity_types[]=claude_chat_deletion_failed
```

A `claude_chat_deleted` entry with the team's project ID explains the missing chat, and `actor` shows who deleted it. A `claude_chat_deletion_failed` entry fits the second report. The `activity_types[]` filter cannot be combined with `exclude_activity_types[]`.